**Decision guide: naming your own IAM roles next to an EFS bucket**

An AWS account that hosts a customer-held S3 bucket for Enterprise Frontier Safeguards (EFS) often has roles of its own that need the bucket, such as the role that deploys the CloudFormation stack. The bucket policy decides which names work. `RoleDigest` below is the 20-character value that makes the stack's role names its own.

| Role | Result |
|---|---|
| No `anthropic-efs-` in name or path | Not caught by the two name rules |
| `role/anthropic-efs-*` that is not `anthropic-efs-${RoleDigest}-*` in the bucket's account | `s3:*` denied by `OnlyThisStacksAnthropicRoles` |
| `role/*/anthropic-efs-*` (under a path) | `s3:*` denied by `NoAnthropicRoleUnderAPath` |

Choose the first row: leave `anthropic-efs-` out of both the name and the path.

A safe name does not exempt the role from the rest of the policy. It holds five statements, and the name rules are two of its four denies. `RequireTls` refuses every request to the bucket or its objects when `aws:SecureTransport` is `"false"`. `NobodyHardDeletesSlabVersions` blocks `s3:DeleteObjectVersion` under `slab/` and `safeguards-data/slab/`. The single allow, `S3DeliversInventoryReports`, is for the S3 service.

If the role's job is to empty the bucket, plan one extra step. The owner has to take `NobodyHardDeletesSlabVersions` out of the policy first, or slab versions cannot be permanently deleted. Deleting the stack does not do this, because the policy resource is kept:

```yaml
RetentionBucketPolicy:
  Type: AWS::S3::BucketPolicy
  DeletionPolicy: RetainExceptOnCreate
  UpdateReplacePolicy: Retain
```